Ingrid runs a bakery and trains after closing. She wants an assistant that can put a new program into her workout app, and adjust an existing routine, instead of only giving advice in chat. Her app is Hevy, a mobile app for logging gym workouts and building routines.

The Hevy plugin for Claude lists five tools, meaning functions available to Claude, whose names begin with create or update:

- `create_hevy_plan`
- `create_hevy_routine`
- `create_hevy_routine_folder`
- `create_custom_exercise`
- `update_hevy_routine`

As the names indicate, four of them make something new: a plan, a routine, a routine folder or a custom exercise. The fifth updates a routine. Hevy's marketplace listing says that users can ask Claude to build routines and training programs and save them directly to their Hevy account, which is what Ingrid is after.